# Self-test: is this team ready for an MCP tunnel on Claude Platform?

MCP tunnels on Claude Platform, in research preview on the Claude API, let Claude call Model Context Protocol (MCP) servers in a private network. Judge each case, then read the answer.

**Case 1.** A team has no Kubernetes cluster, only a VM with Docker and Docker Compose.
*Answer:* The VM is a valid deployment target. The team still needs the remaining prerequisites: a tunnel, a method for the tunnel stack (cloudflared and Anthropic's proxy) to authenticate to the Tunnels API, one or more MCP servers running privately, and the required outbound connectivity.

**Case 2.** A team has a cluster and a tunnel but has not yet started any MCP server.
*Answer:* It is not ready. At least one MCP server must be running in the private network.

**Case 3.** Analysts want to use the private servers from claude.ai.
*Answer:* A Claude Platform tunnel is the wrong tool. They need a separate MCP tunnel in Claude Enterprise, whose network requirements and security model are its own.

**Case 4.** An application uses `claude-haiku-4-5-20251001` for some calls and `claude-opus-4-7` for others.
*Answer:* Both are supported. The other supported models are `claude-haiku-5-5`; `claude-sonnet-4-6`, `claude-sonnet-5`, `claude-sonnet-5-5` and `claude-sonnet-5-6`; `claude-opus-4-5-20251101`, `claude-opus-4-6`, `claude-opus-4-8`, `claude-opus-5`, `claude-opus-5-5` and `claude-opus-5-6`; `claude-mythos-preview`, `claude-mythos-5`, `claude-mythos-5-1` and `claude-mythos-5-2`; and `claude-fable-5`, `claude-fable-5-1` and `claude-fable-5-2`.